**Q: One of our work laptops can't run virtual machines. Our company deploys Claude Desktop with its own model provider. Is Cowork a lost cause on that machine?**

A: No, but it's limited. When a Cowork task runs on your computer, Claude uses a virtual machine (VM) to run shell commands, and some computers can't run that VM. Because your organization deploys Claude Desktop with its own model provider, Claude still runs Cowork tasks on that laptop. What you lose is shell commands: tasks on that computer run without them. Work that depends on a command such as `git clone` or a package install belongs on a computer that can run the VM.